An architect's punch-list app pins defects on site photos, and its developer is moving it from a standard-resolution-tier Claude model to a high-resolution-tier one. Which arguments change in the Python helper that turns Claude's pixel answers into 0-to-1 fractions?

`to_relative_coordinates` defaults to standard-tier limits, `max_edge=1568` and `max_tokens=1568`. High-resolution-tier models need `max_edge=2576` and `max_tokens=4784`. Leaving the defaults in place raises no error and silently shifts coordinates. The width and height arguments are those of the uploaded image.

```python
import math

def resized_size(width, height, max_edge=1568, max_tokens=1568):
    def fits(w, h):
        return (
            math.ceil(w / 28) * 28 <= max_edge
            and math.ceil(h / 28) * 28 <= max_edge
            and math.ceil(w / 28) * math.ceil(h / 28) <= max_tokens
        )

    if fits(width, height):
        return (width, height)
    if height > width:
        resized_h, resized_w = resized_size(height, width, max_edge, max_tokens)
        return (resized_w, resized_h)
    aspect_ratio = width / height
    lo, hi = 1, width
    while lo + 1 < hi:
        mid = (lo + hi) // 2
        if fits(mid, max(round(mid / aspect_ratio), 1)):
            lo = mid
        else:
            hi = mid
    return (lo, max(round(lo / aspect_ratio), 1))

def to_relative_coordinates(
    x, y, original_width, original_height, max_edge=1568, max_tokens=1568
):
    resized_w, resized_h = resized_size(
        original_width, original_height, max_edge, max_tokens
    )
    return (x / resized_w, y / resized_h)

rel_x, rel_y = to_relative_coordinates(
    x, y, original_width, original_height, max_edge=2576, max_tokens=4784
)
```